**A colleague wants to bring old chats over with Import from claude.ai, and another wants the built-in browser. Do features like these make Claude Desktop on third-party (3P) talk to Anthropic?**

Yes, both are optional features that add a connection to Anthropic when you turn them on. Import from claude.ai connects only while a user signs in to claude.ai and fetches an export in the import wizard, so the connection is limited to that step. The built-in browser connects for its site safety check.

Sign in with Claude Console belongs in the same group. It is used when the Claude API is your provider and you have no static key or credential helper. A device that uses any of these has more Anthropic egress than the minimum left after turning off telemetry, updates, and similar connections.